# Choosing between Claude Fable 5.2 and Claude Mythos 5.2

Claude Fable 5.2 (`claude-fable-5-2`) and Claude Mythos 5.2 (`claude-mythos-5-2`) have the same capabilities, so the choice between them comes down to access and rate limits.

**Can you get the model?** On the Claude API, Claude Fable 5.2 needs no access approval. It is also offered on Amazon Bedrock (`bedrock-runtime`), Claude Platform on AWS, Claude Models on Google Cloud (Anthropic managed), Claude Models on Google Cloud (Google managed), and Microsoft Foundry. Claude Mythos 5.2 is limited to organizations verified through one of Anthropic's verification programs, for example the Cyber Verification Program. An organization that wants it applies to the program covering its use case or contacts its Anthropic account team.

**Which rate limit will the traffic use?** Claude Fable 5.2 has a limit of its own. That limit is separate from the combined one shared by Claude Fable 5.1 and Claude Fable 5. The Mythos line is organized differently: Claude Mythos 5.2, Claude Mythos 5.1, and Claude Mythos 5 all draw on one combined limit. A team running old and new Mythos versions side by side is therefore spending from a single limit.

**What doesn't separate them?** These points are identical on both models:

| Property | Claude Fable 5.2 and Claude Mythos 5.2 |
|---|---|
| Context window | 1M tokens by default |
| Output | Up to 128k tokens for each request |
| Fast mode | Supported in Messages API requests |
| Priority Tier | Not supported |

A developer on the Claude API whose organization isn't verified should use `claude-fable-5-2`. A workload that depends on Priority Tier can't get it on either model.